Cmd+Z (Ctrl+Z on Windows) is Undo in Claude Docs. Cmd+Shift+Z and Cmd+Y (Ctrl+Shift+Z and Ctrl+Y on Windows) are both listed for Redo, and Cmd+A (Ctrl+A on Windows) is Select all. Cmd+Y has a second listing among the block shortcuts: in a table, Cmd+Y on Mac or Ctrl+Y on Windows repeats the last table action.